**Q: How do I delete a connector that our Claude for Government tenant pushed down to my organization? My members shouldn't get it.**

You can't remove a connector inherited from a level above, but you can keep it from reaching your members. In **Settings > Config**, open the **Connectors** card, click **Add connector**, give the new connector the same name as the inherited one, and select no products under **Apply to**. A same-named entry at a more specific level replaces the inherited one as a whole, and an entry with no products is delivered nowhere. This only works if no level above yours has locked the **Connectors** card.